**Does Anthropic's HIPAA coverage follow us to Amazon Bedrock or Google Cloud? And what about outside services our app calls?**

Not on partner-operated platforms. Amazon Bedrock and Claude Models on Google Cloud (Google managed) fall outside Anthropic's HIPAA readiness, its arrangement for handling protected health information. The cloud provider is the data processor there, so consult that platform's compliance documentation. Watch the name closely: Claude Models on Google Cloud (Anthropic managed) is a separate offering, where HIPAA readiness does apply to the eligible features it supports.

Third-party integrations are excluded too. Any data that an external tool or service connected to your application processes sits outside Anthropic's HIPAA readiness.